A Claude API application can pay for requests that were refused, since some refusals are billed. Token totals by themselves will not expose that portion of spend. A cost reviewer should work out what share of responses are refusals and, if the share is meaningful, give them a separate line in the profile. Such responses are identified by `stop_reason: "refusal"`.